# Review comments on a Claude Tag operations runbook

The draft runbook covers Claude Tag, Claude in Slack, and its spend limit, the monthly cap on what the organization is charged.

> "If Claude reports a rate limit, increase the spend limit."

Remove this step. The spend limit governs charges and not speed. Rate limits come from Claude Tag's separate throughput limits on starting threads and delivering messages, which many busy channels can hit with plenty of budget left. Raising the spend limit doesn't clear them. The requester should wait the period Claude names in the thread, usually a few seconds, and re-send. The rate-limited request spent nothing. Frequent occurrences go to the account team.

> "Expect repeated warnings once we pass 75%."

Claude posts one heads-up past 75% and one at 90%. Each threshold posts at most once a month for the organization's limit and at most once a month for each channel's own limit. They can recur after the limit is raised.

> "Any admin can open `claude.ai/admin-settings/usage/claude-tag`."

An admin whose role can't view billing is redirected to personal usage settings, as are single-seat Team plans and trial organizations that haven't enabled usage billing. Organizations with a hybrid desktop deployment are sent to personal settings.

> "The limit tracks our discounted rate."

Add the date. Limits count list price until January 1, 2027 (UTC), when most organizations' limits switch to counting usage after any negotiated discount. If the usage page says it shows "list-price spend," list price is what counts, though the invoice still reflects the discount.